**Finding out which authentication method Claude Code reports**

A script that branches on how the Claude Code CLI is authenticated has six possible strings to handle: `claude.ai`, `oauth_token`, `api_key`, `api_key_helper`, `third_party` and `none`. One of them appears as the value of `authMethod`, a field of the JSON status output. To get that JSON, run the following command and leave off `--text`, which would give human-readable output instead:

```bash
claude auth status
```